Drawing out ambiguities so that a spec can be written is the stated focus of the interview in phase 1 of the "How We Claude Code" workshop, a sample in Anthropic's GitHub repository anthropics/cwc-workshops. A user who wants to build a bill-splitting app asks Claude to question them in depth and to surface whatever is unclear about the product. The prompt does not leave the interviewing method open. It specifies the means by name, telling Claude to put its questions to the user through the AskUserQuestion tool.